`PGPASSWORD`, the `password` key, and the spot after the username in a URL are the only accepted places for a database password when self-hosted Claude Managed Agents is upgraded from any release. The text `password=` must not sit inside another value. A `key=value` string has a quoting rule as well: when another key follows `password` or `sslpassword`, wrap the password in single quotes and put a backslash before any quote or backslash in it. The password `ab'cd\ef` would be written like this:

```text
password='ab\'cd\\ef' host=db.example.com
```

The server doesn't start if a string breaks these rules.